**Q: Entra ID sign-in never shows up in Claude Code on some of our computers. We use Microsoft Foundry through the Enterprise Admin Console. What should I check?**

Check those computers' managed settings. While **Azure AI Foundry base URL** is empty in the console, Claude Code doesn't use or offer in-app Entra ID sign-in if the managed settings set any of these variables:

```
ANTHROPIC_FOUNDRY_API_KEY
ANTHROPIC_FOUNDRY_AUTH_TOKEN
AZURE_CLIENT_SECRET
AZURE_CLIENT_CERTIFICATE_PATH
AZURE_FEDERATED_TOKEN_FILE
AZURE_PASSWORD
AZURE_CONFIG_DIR
AZD_CONFIG_DIR
IDENTITY_ENDPOINT
MSI_ENDPOINT
AZURE_POD_IDENTITY_AUTHORITY_HOST
AZURE_CLIENT_ID
AZURE_AUTHORITY_HOST
AZURE_TOKEN_CREDENTIALS
```

With a base URL filled in, `AZURE_CLIENT_ID`, `AZURE_AUTHORITY_HOST`, and `AZURE_TOKEN_CREDENTIALS` don't stop that sign-in. The other eleven then count as cloud credentials, which keep Claude Code from using the console connection.